**Worked example: from vehicle amount to amount payable in the desk_agent eval**

This example applies steps 9.6 to 9.8 of the fictional Acme Insurance manual, used by the desk_agent eval in the anthropics/claude-cookbooks repository. The dollar figures are invented for illustration.

Suppose the vehicle amount is $4,000 and the deductible is $500. Towing, which step 9.7 pays per manual section 3.9, comes to a payable $150. The policy carries a rental endorsement, without which no rental would be paid, with a $40 daily limit and a $900 aggregate limit.

*Rental days.* The customer picked up the rental on May 1, and the car reached the shop on May 3. Counting begins at the later of those events, May 3. Repairs were completed on May 10 and the rental was returned on May 12. Counting ends at the earlier of rental return and repair completion or settlement, so May 10. In calendar days, May 3 to May 10 is 7 days.

*Rental amount.* The billed rate is $45, so the lower daily limit of $40 applies. Seven days at $40 is $280, which is under the aggregate cap.

*Deductible.* The insured is 0% at fault, but the other carrier has not accepted 100% liability. The fault-based waiver under section 3.1 needs both conditions, so it fails. The vehicle amount after the deductible is $3,500. Had the deductible exceeded the vehicle amount, the result would stop at zero. Towing and rental are untouched, because the deductible never applies to them.

*Totals under step 9.8.* Gross indemnity uses the vehicle amount before the deductible: $4,000 + $150 + $280 = $4,430. Amount payable uses the vehicle amount after it: $3,500 + $150 + $280 = $3,930.